A cancellation notification (`notifications/cancelled`) asks three things of the MCP server that receives it, according to the Model Context Protocol (MCP) 2026-07-28 specification. The server SHOULD stop processing the cancelled request, SHOULD free the resources associated with it, and SHOULD refrain from sending a response for it. Exceptions exist: the server MAY ignore the notification when the request is unknown, already completed, or cannot be cancelled.